The solo developer of a beekeeping supply-ordering agent wants old catalog lookups dropped from long chats and would rather not tune anything yet. Before shipping, she needs to know what the untuned behavior is.

On the Claude API, the fit is tool result clearing, a context editing strategy in beta (header `context-management-2025-06-27`). Naming only its type is enough:

```python
context_management={"edits": [{"type": "clear_tool_uses_20250919"}]}
```

With those defaults, clearing activates once the prompt exceeds 100,000 input tokens, and the 3 most recent tool use/result pairs are kept. No `clear_at_least` minimum applies, and no tool is excluded. Because `clear_tool_inputs` is `false`, only results are removed and the parameters of Claude's tool calls stay in place. One exception holds regardless of settings: a tool call that the application answered with `status: "running"` is never cleared, and its results are not cleared either.